**Why was my agent definition rejected after I removed an `mcp_toolset`?**

*I took the toolset out of `tools` but left the server in `mcp_servers`, thinking an unused server would just be ignored.*

It isn't ignored. Claude Managed Agents (beta) checks the link between Model Context Protocol (MCP) servers and toolsets in both directions. Each `mcp_servers` entry needs an `mcp_toolset` in `tools` that references it, and each `mcp_toolset` has to name a server that was declared. The API rejects a definition with an unreferenced server, which is your case, and also one with a dangling toolset.

Either delete the server entry too, or restore the toolset. For a server named `github`:

```json
{ "type": "mcp_toolset", "mcp_server_name": "github" }
```